Over lunch at a developer meetup, three founders compare notes on who stores and reviews their Claude safety data. One sells a grant-writing assistant to nonprofits. Another runs an architecture practice where only employees use Claude. The third resells a Claude chatbot and once accepted Anthropic's zero data retention (ZDR) terms, nothing more.

Each needs a different path around Enterprise Frontier Safeguards (EFS), which places safety data in a bucket held outside Anthropic.

- The grant-writing vendor serves Claude to its own customers, so it follows the setup for offering EFS to customers. This is in beta and requires Anthropic's approval.
- The architecture practice wants EFS for its own team's work, so it gets EFS for its internal organization.
- The chatbot reseller accepted only the ZDR terms, not the EFS terms, so it follows the User profiles guide instead.